**The "Built-in browser" toggle is on in our Claude organization settings, yet the browser seems restricted. Isn't that toggle the only control?**

It isn't the only one. On Claude Team and Enterprise plans, the **Built-in browser** setting in **Organization settings > Capabilities** turns the desktop app's browser on or off for the organization. In addition, two Claude Code managed settings are able to restrict the built-in browser or turn it off. When the toggle is on and the browser is still limited or unavailable, review your organization's Claude Code managed settings, including how they apply to Cowork and chat.